**Q: I'm starting on a web app with Zoom video and want it to look sharp. Does the Zoom plugin for Claude have anything on HD, and which skills would it use?**

It does. The partner-built Zoom plugin, found at `partner-built/zoom-plugin` in Anthropic's knowledge-work-plugins GitHub repository, includes a use-case guide called HD Video Resolution. That guide explains how to achieve 720p and 1080p video quality in Zoom Web SDKs, including the viewport size requirements that affect resolution. It lists two skills as needed: **zoom-meeting-sdk** (Web) and **zoom-video-sdk** (Web). The file is `skills/general/use-cases/hd-video-resolution.md` inside the plugin. The Zoom plugin as a whole is a Claude plugin for planning, building and debugging Zoom integrations.